**Textbook passage: where an agent's reasoning lives between requests**

An agent built on Claude Platform can pair tool use with thinking, the reasoning Claude performs before responding. Claude then reasons in the gaps between tool calls and holds on to that reasoning across turns. Anthropic illustrates the arrangement with a small inventory agent in the example "Build an agent that thinks across tool calls".

The application plays an active part in this continuity. A tool loop is the cycle in which Claude calls a tool, the application runs it, and a new request delivers the result. With thinking on, that new request has blocks to return: each assistant turn goes back exactly as it came, including its `thinking` and `redacted_thinking` blocks. Editing, reordering or dropping a block from a run of blocks produces a 400 `invalid_request_error`. Three further subjects belong to thinking with tool use: changes made during a turn, tool choice, and the places where thinking appears.

Retained reasoning occupies space. Thinking counts against the context window, so an agent's history can consist of more than its messages and tool results. How much earlier thinking stays is a per-model matter, because Claude models differ in which thinking blocks from previous turns they keep. A context estimate made for one model should be redone for another.

Prompt caching is affected too. When thinking is in use, certain things invalidate the prompt cache, and lost cache hits are a known symptom to investigate. Breakpoint placement has a firm rule: a thinking block cannot carry `cache_control`, and the API answers such a request with `Extra inputs are not permitted`. The breakpoint belongs on a later block, and the thinking that precedes it is cached with it.